"Set benchmarks for the progress that matters to you" is the closing part of AI Fluency for Scientists (beta), a Claude Academy course. It notes that new models come out often and that their public scores say little about one's own work. Learners build a repeatable benchmark of their own, so they can tell in minutes whether a new model is better at their work, and they decide in advance what they will do when it is.